"We backed up her add-in chats last week. Which flag loads them back in?" a help desk lead at a law office asks a colleague, after a paralegal's Claude history in Word disappeared.

No such flag exists. The export scripts in the claude-for-msft-365-install plugin, `export-addin-data.sh` for macOS and `export-addin-data.ps1` for Windows, do not put data back into the Claude Office add-in, and that is on purpose. The plugin's export guide gives two reasons. Writing into Office's storage risks damaging a setup that is working. The right move also depends on why the data went missing in the first place.

The scripts are read only: they read Office's storage and write only to the folder named for the export. On Windows, the case worth checking first is whether Office is signed into a different account than the one the chats were created under.